**Session reached its budget and a call is waiting on me. Answer first, or raise the budget first?**

Raise or remove the budget first. At the budget, a Claude Managed Agents session with async tools has two kinds of script that the server ends: one that makes another call after its first budget error, and those that it had paused because the agent has a lot of unread output.

To keep those scripts, change the budget before any open call on their thread gets a result. For a call that waits on you, that means before you answer it. One case differs: if only MCP Tasks run on a thread, the server cancels them and ends their scripts.